**Q: Our backend has two services calling Claude, and only one of them should go through Enterprise Frontier Safeguards. They use different models, so can I split it by model name?**

Splitting by model won't work. On Claude Platform, a workspace with Enterprise Frontier Safeguards (EFS, in beta) applies it to all requests and all models; it can't use EFS for some models and skip it for others.

Split by workspace instead. Keep separate workspaces, one with EFS enabled and one without, and direct each service's traffic to the right one. You choose the workspace by API key or by workspace ID.